**Worked example: following one entry from folder to publication in claude-code-playground**

Suppose an Anthropic staff member wants to share a Claude Code hook in anthropics/claude-code-playground, the Anthropic DevRel team's public playground on GitHub. The path described in CONTRIBUTING.md begins in the project's private source repository.

First, she consults the directory map in the root README, which lists directories such as `claude-code/hooks/`. She creates a new folder under the right one and copies `_template/README.md` into it. Next she goes through each item in `_template/PREFLIGHT.md`, then runs the private repository's pre-flight scan locally. Her fourth step is to open a pull request with the pull request template.

Being on staff does not exempt her from the project's general rules. Pull requests from Anthropic staff, like any others, are checked by the CLA Assistant workflow, which asks each contributor to sign the Contributor License Agreement in `CLA.md`. She is also expected to follow the Code of Conduct in `CODE_OF_CONDUCT.md`, as is everyone taking part in the project.

The entry reaches the public repository through a manual process. A maintainer makes a clean checkout of the private `main` and exports from it. The maintainer then reviews the full diff and commits and pushes by hand, following internal instructions that are stored in the private repository.